**An unfamiliar legal name on an Airwallex account**

Seeing a legal name that differs from the owner's business does not prove that the wrong Airwallex account is connected. The name returned by `get_account_details` can differ while the account nickname still matches the business. The nickname or the account's identifiers should be checked first, and the run should not be halted on the legal name by itself. Claude gets this guidance from invoice-chase, one of the skills in Anthropic's small-business plugin.